The trigger for background compaction (beta, Claude API) decides when to request a summary. It can measure conversation size by adding the latest response's input and output tokens; the reply counts because the next request sends it too. The sum is compared to a threshold set near the real input budget, and no compaction request may be pending. In Python, `pending` holds any in-flight request:

```python
conversation_tokens = response.usage.input_tokens + response.usage.output_tokens
if conversation_tokens > COMPACT_AT_TOKENS and pending is None:
    sent = len(history)
    # submit the compaction request here
```